Rate differential, inflation gap, spot and upcoming event risk are the four elements of the macro view that the FXMacroData plugin offers for a foreign exchange (FX) pair, that is, one currency quoted against another. A Claude user who has added the plugin from the marketplace gets this view of a pair through the slash command `/pair-brief`.